**The Four Concepts of Claude Managed Agents**

Claude Managed Agents rests on four concepts. Three have their own API endpoints, and one does not.

The **Agent**, at `/v1/agents`, is a persisted and versioned object. It records what the agent can do and what persona it has: the model, the system prompt, the tools, the MCP servers and the skills.

The **Environment**, at `/v1/environments`, is a template. It holds the configuration from which containers are provisioned, and it is not itself a running machine.

The **Session**, at `/v1/sessions`, is a stateful interaction with an agent. It brings together the ID of an agent that already exists, an environment and initial instructions, and its output is an event stream.

The **Container** is the concept with no endpoint. It is an isolated compute instance in which the agent's tools execute, such as bash commands, file operations and code.

A common misreading places the whole agent inside the container. The agent loop, meaning Claude and the tool calls it makes, runs on Anthropic's orchestration layer. That layer acts on the container by issuing tool calls, so the container serves as the workspace for tool execution.

The concepts pair up neatly. The agent configures the loop on the orchestration layer, and the environment configures the container where the tools run. A session then names one of each and carries the interaction between the developer's application and the agent.